# When Claude Code usage moves to a Claude Console organization

If a claude.ai login ends and Claude Code keeps working, usage may now be billed to the user's Claude Console organization. That happens when Claude Code carries on with the sign-in from `ant auth login`. On November 6, 2026, Claude Code 2.1.319 introduced two notices about it: a warning when the claude.ai login ends and the other sign-in takes over, and a startup line, in a case where that sign-in is in use, identifying the organization that pays.